A production pipeline that must collect every Compliance API activity recorded since its previous poll drives its iteration from two response fields, `has_more` and `first_id`. In pseudocode:

```text
cursor = stored_cursor
loop:
  page = GET /v1/compliance/activities?before_id={cursor}&limit=5000
  store(page.data)
  if page.first_id is not null:
    cursor = page.first_id
  if not page.has_more: break
persist(cursor)
```

The null check leaves the cursor as it was when a page has no `first_id`. Rotating the API key between runs doesn't invalidate the saved cursor. This pattern is the Activity Feed catch-up loop.